Suppose one run in Claude Managed Agents needs a different system prompt or tool set from the one its agent normally uses. The session for that run can override the configuration, and the change holds for that session only. The lasting home of these values is the agent object at `/v1/agents`, where `model`, `system` and `tools` are set.